**Dismissing stale approvals on Claude Tag pull requests**

Dismissing stale approvals when new commits are pushed is a GitHub option that keeps an approval from carrying over to a later push. Turn it on whenever you require a second approval on pull requests that Claude Tag opens. It applies to both approaches: GitHub's built-in requirement of two approving reviews, and a custom required status check that only Claude's pull requests must pass. Those two approaches are set in a branch protection rule or ruleset on each branch Claude targets.